**Q: I saw something called ThunderPhone in the Claude marketplace. What is it?**

ThunderPhone is a voice AI platform for phone agents, meaning AI agents that answer and place real telephone calls. The entry in the Claude marketplace on claude.com is its connector, which gives Claude access to your ThunderPhone workspace. Once it's added, you can build, test and run AI phone agents from inside Claude. ThunderPhone's listing sums up the scope this way: "create agents, get numbers, place calls, run test suites and campaigns, and review recordings and transcripts." So the agents belong to the ThunderPhone platform, and Claude works with them through the connector's tools.